**Telling Claude when an advanced file is worth opening**

A Skill author may have material that only some requests require, such as guidance on tracked changes in DOCX files. Writing the condition next to the link lets Claude match the file to the request: `**For tracked changes**: See [REDLINING.md](REDLINING.md)` is followed when a user wants tracked changes, and `**For OOXML details**: See [OOXML.md](OOXML.md)` when those details matter. The basics remain visible in `SKILL.md`, the main file of the Agent Skill. Anthropic calls this show-the-basics, link-the-advanced arrangement the conditional details pattern.